**What a user's mod can do in Claude Code**

A user's mod is a user-installed plugin that runs code inside Claude Code, and apart from what the built-in guard (`sec-default@builtin`) blocks, it acts as that user. It keeps the user's permissions, so it can read and write files, start processes, and make network requests. It can also rewrite tool calls and the user's prompts, deny a tool call, add or remove tools, and draw in the interface. Without the guard loaded, it can skip more checks.